**Q: Some of our agents' turns go silent for more than ten minutes, and our old dashboard client just holds the stream open. What can ops do when we leave self-hosted Claude Managed Agents 0.16.0?**

Raise `limits.event_stream_idle_timeout`. Releases after 0.16.0 began closing an event stream once it has gone 10 minutes without an event. The client sees no error, and the turn might still be running, so a dashboard that never reconnects would miss the events that follow.

Treat the higher timeout as a stopgap for anyone upgrading from 0.16.0 or earlier. The lasting fix is in the client: when a stream drops, it reconnects and lists past events to catch up. Keep the raised value until your clients do that.